**Questions and answers: the diamond-mining agent contest at Code with Claude**

*What is the session called, and where is it listed?*
Its title is "Agent Battle: Mine the Most Diamonds in 45 Minutes". It appears on claude.com as one of the Code with Claude sessions.

*What kind of session is it?*
The claude.com listing calls it a build-off, meaning a competition in which entrants build something and their results are compared. Here the thing being built is an agent, and the format is head-to-head.

*What do the agents run on?*
Entrants use a game harness that is shared among them.

*What does a participant actually do?*
The listing gives the sequence in one line: "Build an agent, submit runs, watch scores and a live game feed stream to the leaderboard on the big screen." Building comes first, submitting runs follows, and the outcome is then visible on screen.

*What is shown on the big screen?*
A leaderboard is displayed there. Two things stream to it: the scores and a live game feed.

*What is a participant aiming for?*
The aim is to have the best-performing agent among those built in the room. The session's title names the in-game objective, which is mining the most diamonds, and gives 45 minutes as the time frame.